**Q: We're migrating a service that never used thinking on Claude Sonnet 4.6. I figured max_tokens only covers the visible answer, so can I carry the same value over to Claude Sonnet 5?**

Revisit that value, because `max_tokens` covers more than the visible answer. It is a hard limit on total output, meaning thinking plus response text.

The difference matters in your migration. Requests without a `thinking` field ran without thinking on Claude Sonnet 4.6, but on Claude Sonnet 5 they run with adaptive thinking by default. A limit sized for response text alone now has to hold thinking as well.

For workloads that previously ran with thinking off, try thinking on with lower effort levels on Claude Sonnet 5. Effort is the parameter that trades capability for faster speed and lower cost.